**How to have Claude train a machine learning model on a CSV**

Claude's code execution and file creation feature lets Claude do data science work inside a conversation. It is available on Free, Pro, Max, Ultra, Team and Enterprise plans, on the web, Claude Desktop and Claude Mobile.

1. Confirm that the feature is on. On Free, Pro, Max and Ultra plans, the **Code execution and file creation** toggle (called **Create and edit files** in the updated Settings layout) is under Settings > Capabilities, and you can switch it on or off whenever you like. In Team and Enterprise organizations, an owner can disable it.

2. Upload the data. Claude processes CSV, TSV and other data files. Each upload can be up to 30MB, the same maximum that applies to each download. Different limits apply to files that you send to or save from connected apps.

3. Name the outcome to predict and ask for a write-up:

```
Build a machine learning model from this CSV to predict which orders will be
returned. Output a report summarizing what you did and the results.
```

4. Watch the work. Claude shows readable summaries of its actions, and you can stop it at any moment, which Anthropic recommends doing if Claude uses or accesses data unexpectedly. The actions that Claude took in its sandbox remain open to review and audit.

5. Read the explanation. Claude trains the model on your data in Python, then describes what it did, the quality of the model and the results.

6. Ask for supporting material if you want it, such as a Python analysis script or a chart saved as a PNG image.